**Finding which step made an agent turn slow**

*One turn of our Claude Managed Agents session took ages. Can OpenTelemetry break it down, or is a turn a single opaque block?*

You can break it down by expanding the `anthropic.session.turn` span. Each call to the model appears under it as an `anthropic.model_request` span, and each outcome evaluation has a span too. Tools that the API runs get a tool span, such as `anthropic.tool_use bash`. That rule has some exceptions, which the tool span entry of the OpenTelemetry span reference lists. A turn may also hold a nested `anthropic.session.turn` span for a turn on another thread, with its own model request below it. Compare the durations of these children to locate the slow step.